**Q: My team keeps going back and forth about whether to bid on a government contract we found. Does the GovTribe plugin for Claude have anything that helps with that kind of call?**

The skill for that is `govtribe-capture-workflows`, one of five in the GovTribe plugin in the Claude marketplace. According to GovTribe's listing, it assesses government contracting opportunities and pursuit decisions, and bid/no-bid recommendations are the first use that its description names.

The same skill is meant for several related questions: eligibility and vehicle-access gates, opportunity fit, pipelines, incumbents and competitors. A team weighing one contract could therefore ask whether it passes those gates, how well the opportunity fits, and who the incumbent and competitors are. Turning the solicitation into a compliance checklist or draft response belongs to a different skill, `govtribe-proposal-workflows`.